**Q: My Claude Agent SDK agent generates one report each night. Do I really need an HTTP server and session handling for that?**

You don't. The simplest deployment is an ephemeral container: it runs the agent once on a prompt from an environment variable, prints the result and exits, with no server, sessions or state. That is enough for "take input, produce output, stop" work such as nightly report generation, invoice processing, batch translation and one-off analysis. The Claude Cookbook's Python hosting notebook (May 22, 2026) runs its `research-agent` image this way, with the API key in `hosting/.env`:

```bash
docker run --rm --env-file hosting/.env \
  -e PROMPT='What is the Claude Agent SDK, in one paragraph?' \
  research-agent
```